**Q: Since Claude Tag Bundles can be created through the API, I assume I can delete them and swap their connectors that way too. Correct?**

No, those two operations are the exceptions. The Anthropic Terraform provider's page for `anthropic_beta_claude_tag_bundle` says that a Bundle, the named set of access Claude can use in a Slack channel or workspace, can be created and edited either in claude.ai or through the API. Changing a Bundle's connectors is possible only in claude.ai, and the same limit applies to deleting the Bundle. An automated workflow can therefore create a Bundle and edit it through the API, but someone has to go to claude.ai to alter its connectors or remove it.